**Q: My `PostToolUse` hook is meant to collect tool errors, but it never sees any. Where do failures show up in the Python Agent SDK?**

They go to a different event. In `claude-agent-sdk`, `PostToolUse` is called after a tool call succeeds, while `PostToolUseFailure` is called when a tool execution fails. The failure event's input type is `PostToolUseFailureHookInput`. It gives you `tool_name`, the tool that failed, along with `tool_input`, the parameters that were used, and `tool_use_id`, the unique identifier for that tool use. The reason is in `error`, a `str` containing the error message from the failed execution.

```python
def format_failure(hook_input):
    return (
        f"{hook_input['tool_name']} ({hook_input['tool_use_id']}) "
        f"failed: {hook_input['error']}"
    )
```

One exception applies: cancelling a running tool with `interrupt()` does not fire `PostToolUseFailure`.